`deletion_protection` is a Boolean argument of the Anthropic Terraform provider's `anthropic_workspace` resource. It decides whether Terraform refuses to destroy or replace the workspace, an action that archives it. The default is `true`, so the refusal is in place unless the configuration says otherwise. Destroying or replacing the workspace takes two steps: set the argument to `false` and apply that change, then carry out the destroy or replacement.

```terraform
resource "anthropic_workspace" "example_workspace" {
  name                = "Workspace Name"
  deletion_protection = false
}
```